**We already have zero data retention on our main organization, and I'm about to create a second one under the same account for a new department. It inherits the setting, right?**

It won't inherit anything. Zero Data Retention (ZDR) for Claude Code on Claude for Enterprise is enabled one organization at a time, and sharing an account with a ZDR organization does not extend it automatically. Your new department's organization needs its own enablement, and that is done by your Anthropic account team. Contact them whenever you create an organization that should have ZDR. Until they have enabled it there, Claude Code sessions that authenticate into the new organization are not covered by ZDR.